# Reference card: the `multiagent_20261001` block

An agent definition in Claude Managed Agents (beta) controls cooperation with other agents through its `multiagent` block. This card covers the `multiagent_20261001` type. On Amazon Bedrock, neither this type nor advisor models are available.

## Three independent switches

| Setting | Default | Purpose | Takes |
| --- | --- | --- | --- |
| `advisor` | Disabled | An advisor model | A `model`, no agent list |
| `subagents` | Enabled | Delegation to listed agents and to agents the agent defines itself | Up to 20 in `subagents.predefined_agents` |
| `workflows` | Enabled | Dynamic workflows (agent-written programs that run many agents) | Up to 20 in `workflows.predefined_agents` |

## All three together

```json
{
  "type": "multiagent_20261001",
  "workflows": {
    "type": "enabled",
    "predefined_agents": [{ "type": "agent", "id": "agent_01Lm4cV8yQ2tNs7XbKdR5h" }]
  },
  "subagents": {
    "type": "enabled",
    "predefined_agents": [{ "type": "agent", "id": "agent_01J8XkN5uT3vHpLqRfWdY2" }]
  },
  "advisor": { "type": "enabled", "model": "claude-opus-5-6" }
}
```

## Who can be listed

An agent with its own `multiagent` set is ineligible for another agent's lists, both as a subagent and in `workflows.predefined_agents`. Self-reference is allowed in either list: the entry `{"type": "self"}` reads back as the agent's own `id` and `version`.

## What an update does when the type stays the same

| In the request | Stored result |
| --- | --- |
| Setting or field omitted | Unchanged |
| Setting or field is `null` | Default, for it and everything inside it |
| `predefined_agents` list | Replaces the whole stored list |
| Setting with a different `type` | Replaces the stored setting, and omitted fields take defaults |

Each object in the request must include `type`. An enabled `advisor` must include `model`.